A postdoc has trained a model on blood cells measured for both RNA and surface proteins, and one method call hands back two arrays. She needs to know which is which before saving them.

Her data is CITE-seq (RNA plus antibody-tagged surface proteins), and totalVI models both together. The totalVI CITE-seq reference in the scvi-tools skill of Anthropic's Bio-Research plugin (repository anthropics/knowledge-work-plugins) settles the order. On a trained totalVI model, `get_normalized_expression(return_mean=True)` returns normalized RNA expression first and denoised protein expression second:

```python
rna_norm, protein_denoised = model.get_normalized_expression(return_mean=True)
adata.layers["totalVI_normalized"] = rna_norm
adata.obsm["protein_denoised"] = protein_denoised
```

The RNA goes into the `totalVI_normalized` layer of the AnnData object. The protein values, which have background noise removed, go into `obsm["protein_denoised"]`. Swapping the names on the left would put each array in the wrong place.